**New to this. When Claude Code stops Claude from touching the main checkout during a worktree session, does Claude find out why, or does the action just quietly fail?**

Claude is told. Each time worktree isolation refuses a tool call, Claude receives the refusal as a tool error, and that error names the worktree and says how to proceed. Isolation here means a session that you started with `--worktree` (without `--tmux`) or that Claude moved with the `EnterWorktree` tool. The refusals come from Claude Code's checks on file edits that target the main checkout, on commands whose working directory is there or can't be verified, and on commands that redirect git there. For example, a blocked `Edit` on a main-checkout path comes back to Claude as such an error.